**Why are some Compliance API security posture controls rated `descriptive` instead of passing or failing?**

Three statuses lead to the `descriptive` rating, and each has its own reason, so read `status` to tell them apart.

The status `descriptive` belongs to information-only controls. These are reported without being rated, and the response never shows an attestation for them, whatever value was attested. The status `not_applicable` can occur on any kind of control and says the control does not apply to the organization. The status `not_evaluated` can also occur on any kind, and it means something could not be read: either the control's own setting or another setting that determines whether the control applies.

All three appear as Descriptive on the Security posture page.